**Am I right that `quick_clustering()` in the scvi-tools skill's `model_utils.py` also pulls marker genes and saves everything?**

No, those jobs belong to separate functions. In the scvi-tools skill of Anthropic's bio-research plugin, `quick_clustering()` in `scripts/model_utils.py` has three listed steps: neighbors, UMAP and Leiden clustering. Marker genes come from `get_marker_genes()`, which extracts differential expression (DE) markers. Output is written by `save_results()`, which saves the model, the data and the plots. A fourth helper, `evaluate_integration()`, computes integration metrics. All four are importable functions intended for custom workflows, so a script that needs clusters, markers, metrics and saved output would use each function for its own step.